**Using a skill straight from GitHub with `ant apply`?**

*I'd rather not copy someone else's skill directory into my repo. Also, will it change under me when they push?*

You can skip the copy. In files handled by `ant apply`, the `ant` CLI command that syncs Claude API resources from your repository, a skill reference may be a URL in this form:

```text
https://github.com/<owner>/<repo>/tree/<branch>/<dir>
```

A directory of Anthropic's open-source skills repository, `https://github.com/anthropics/skills`, is one example. The command fetches that directory and uploads it. New pushes won't reach you unexpectedly: the reference stays pinned to the commit it resolved to, and moves only when you run with `--upgrade`. When the repository is private, set `GITHUB_TOKEN`.